A developer adapting a proof-checking workflow assumes that the weakest model should get a stripped-down version of it, and plans to cut steps. Reading the math-olympiad plugin for Claude Code, in the anthropics/claude-plugins-official repository, he finds the opposite recommendation.

The Haiku rationale in `model_tier_defaults.md` reads: "The skill's value is highest where the base model is weakest. Give Haiku the full harness." The harness is the structure built around the model. For Haiku it consists of 12 parallel solvers, 7 verifiers with a threshold of 5 confirms or 3 refutes, a sweep of all 12 verifier patterns and a presentation pass with 3 drafts. The file holds that scaffolding is where the leverage is for this tier, so trimming the steps would remove support from the model that gains most from it.